**How to stop scripts in HTML previews for SSH and WSL sessions in the Claude desktop app**

People who work in an SSH or WSL session in the Claude desktop app can open HTML files in the Browser pane or the **Files** pane. The managed-only setting `disableRemotePreviewScripts` keeps scripts in those files from running. With it on, HTML previews in the Browser pane run no scripts, and the file pane displays those sessions' HTML files as code. External browsing in the Browser pane keeps working.

1. **Check app versions.** The Browser pane honors the key from Claude Desktop v5.1231.0, and the file pane honors it from v7.37095.0.

2. **Handle older installs.** To stop scripts in the Browser pane's HTML previews on versions before v5.1231.0, also set `disableBrowserExternalNavigation`. That key turns off external browsing as well, so check how it affects Cowork and chat before setting it.

3. **Add the key.** On a computer that already receives managed settings, add this to `managed-settings.json`:

```json
{
  "disableRemotePreviewScripts": true
}
```

   The value must be the JSON Boolean `true`. The desktop app ignores anything else, and a non-Boolean such as the string `"true"` or the number `1` also produces a logged warning.

4. **Cover computers with no managed settings yet.** If the machine running the desktop app receives no other Claude Code managed settings, set `parentSettingsBehavior` to `"merge"` in the managed settings you create:

```json
{
  "disableRemotePreviewScripts": true,
  "parentSettingsBehavior": "merge"
}
```

5. **Restore WSL on Windows.** Creating a managed settings file on Windows also removes WSL sessions for users until you allow them, so plan that change together with the rollout.